**What the region setting commits you to in EFS on Google Cloud**

For a platform using Enterprise Frontier Safeguards (EFS, in beta) on Claude Models on Google Cloud (Google managed), the region on a request selects more than an endpoint. Consider this Python code, which needs the SDK's Google Cloud support installed:

```python
from anthropic import AnthropicVertex

client = AnthropicVertex(project_id="my-project", region="us")
reply = client.messages.create(
    model="claude-fable-5-2",
    max_tokens=256,
    messages=[{"role": "user", "content": "Summarize this ticket."}],
    user_profile_id="uprof_011CZkZCu8hGbp5mYRQgUmz9",
)
```

`user_profile_id` names the end customer, and the SDK sends it as the `anthropic-user-profile-id` header. `region="us"` has these consequences.

**It requires a saved bucket.** Pick only a region where you saved a Cloud Storage bucket for retained data. On a `storage_bucket_required` error, verify that the region's bucket is active and that EFS is turned on for the project.

**It places the customer on shared storage.** Every end customer in the project uses the same bucket and encryption key for a given region. A failure of either reaches all who use it and stops there.

**It ties the customer to two failure modes.**

| | Bucket unavailable | Key unavailable |
| --- | --- | --- |
| Onset | After a grace period of up to 24 hours | Within about an hour |
| Effect | Requests are refused | Requests can be refused until the key works again |
| Models | Those that EFS covers | Any Claude model |

The key column matters to platforms that created and saved their own key, which is an optional part of setup.